**Thumb reach and scroll hints in Claude on mobile**

A partly visible next card tells a mobile user that there is more to swipe to, and primary actions placed low on a card stay within reach of the thumb. Both techniques come from Anthropic's mobile guidance for the inline carousel, the MCP App display mode that shows items side by side in a Claude conversation and whose cards are tuned for swiping horizontally.